**`compact_20260112` is accepted in a single form on a thread**

`compact_20260112` is the edit behind compaction at a token threshold, in which the API summarizes a conversation once it reaches a set token count. A Claude message thread (beta, header `message-threads-2026-08-12`) takes this edit in just one form. Support covers three platforms: the Claude API, Claude Platform on AWS, and Claude in Microsoft Foundry. The other variety, compaction on demand, is among the features that threads don't support.